**Can I charge my customers from the summed thinking estimates?**

*We already total `estimated_tokens` for a progress meter in our Claude app, and reusing that figure for invoices would save some plumbing.*

Use `usage` for invoices. The `estimated_tokens` values, which the `thinking-token-count-2026-05-13` beta header adds to streamed `thinking_delta` events, are approximate counts of reasoning tokens. They exist to show how much Claude has thought so far, so they suit your meter. Adding them together gives a running total, but it's still a total of approximations.

The billed token count is in the response's `usage`. Keep two separate numbers in your app: the summed estimate for the live display, and `usage` for anything involving cost.